An administrator who plans to cut Anthropic off from a bucket used with the Enterprise Frontier Safeguards (EFS) beta should consider the workspace's traffic first. Where the bucket holds Sealed Safety Data, that workspace's requests may be refused from then until access comes back. Removal is permitted, and it has a defined sequence whose order must be kept. On both Google Cloud Storage and Amazon S3, the sequence is titled "Stop using your bucket".